**Could someone show a minimal config for rolling out a single HTTP MCP server to all our Claude Code users?**

An administrator puts this in `managed-settings.json`, using the `managedMcpServers` key. It provides one HTTP server named `search`:

```json
{
  "managedMcpServers": {
    "search": {
      "type": "http",
      "url": "https://search.example.com/mcp"
    }
  }
}
```

The object key, `search`, is the server's name, and `url` has to be an `https://` address. Users need Claude Code v2.1.259 or later. They can turn the server off but can't edit or remove it. In user, project or local settings the key is ignored with a warning, and it isn't read in Claude Desktop's Cowork sessions or in its Code tab on a third-party deployment.